**`"allow"` and `"deny"`: the two Inference hooks verdicts**

`"allow"` and `"deny"` are the values of the required `action` field in an Inference hooks verdict. Inference hooks, available only to Claude Enterprise organizations, have Anthropic call the organization's AI security server, an HTTPS service that judges governed requests. With `"allow"`, inference or the file proceeds; with `"deny"`, it is rejected. Either outcome travels as a JSON body with HTTP 200. A deny can also carry the optional `deny_reason` and `reference_id` fields.

```json
{
  "action": "allow"
}
```